Running a model through more than one cloud provider adds work, and a cloud architect at an insurer has to justify it to her manager. Coinbase, the cryptocurrency exchange, offers a precedent with its multi-cloud strategy, meaning Claude is used across different cloud platforms. Anthropic's case study says this approach ensures high availability and effective load balancing, enhances security through redundancy, and optimizes performance and cost by managing AI model quotas across those platforms. Varsha Mahadevan, Senior Engineering Manager at Coinbase, said Anthropic's multi-cloud solution "stands out for its scale, performance and security" and added: "It exceeded our performance benchmarks and met all our security requirements, making it the ideal solution." The benchmarks and requirements she mentions are Coinbase's own.